`server.type` is a field in an MCPB manifest, the `manifest.json` inside a bundled local MCP server. It accepts one of three values: `node`, `python` or `binary`. According to the build-mcpb skill in Anthropic's mcp-server-dev plugin, the field is informational only, and the actual launch comes from `server.mcp_config`.

```json
"server": {
  "type": "node",
  "entry_point": "server/index.js"
}
```